# Decision Guide: Should an MCP Server Keep `initialize`?

Maintainers of Model Context Protocol (MCP) servers face this choice because of SEP-2575, "Make MCP Stateless" (created 2025-06-18, Final), which removes the `initialize` handshake. The proposal tries to keep existing functionality and use cases intact, yet it describes itself as a fundamental, backward-incompatible change that needs a new version of the protocol. It is a historical record, so the current MCP specification governs wherever the two differ.

**The server must still serve clients that know only the older protocol version.** Keep `initialize`. SEP-2575 says that a server wishing to support old and new clients **MAY** do so by continuing to implement the old `initialize` RPC for legacy clients while also exposing the stateless RPCs, such as `server/discover`, for updated ones. A legacy client then connects as follows:

1. The client sends initialization.
2. The server, which supports the older version, answers as that version's spec requires.
3. Both sides go on communicating under the older version.

**Every client of the server has moved to the newer version.** The server can leave `initialize` out. Supporting both generations is permitted and is not required.

**On any path that has no handshake.** Review authentication. Since no session handshake takes place, each request has to be authenticated and authorized on its own. Implementations **MUST** make certain that taking away the initialization phase opens no way around authentication. A server whose credential check ran only during `initialize`, for example, needs that check on every stateless request. Apart from per-request authentication, the proposal reports no new security concerns.